# FAQ: targets, tools and exit codes in `claude plugin eval`

These answers cover `claude plugin eval`, the plugin testing command in Claude Code v2.1.269 and later.

**Why was my plugin path not treated as the target?**
Check its position. Written after `--tag`, `--allow-tools`, `--disallow-tools`, or `--json`, it can be taken as a tag, a tool name, or the JSON output path. Put it first:

```bash
# risky: ./formatter can be read as a tool name
claude plugin eval --allow-tools Bash ./formatter

# safe
claude plugin eval ./formatter --allow-tools Bash
```

**Does the target have to be a directory?**
No. A single `prompt.md` or `case.yaml` file works, as does an installed plugin given as `name` or `name@marketplace`, or `name@skills-dir`. A folder loaded with `--plugin-dir` is addressed as `name@inline` on Claude Code v2.1.349 or later. With no target, the current directory is used.

**How does the agent get to edit files or use my plugin's MCP tools?**
Tools beyond the read-only set must be granted through `--allow-tools <tools...>`, for example `Bash`, `Write`, `Edit`, or `"mcp__plugin_<plugin>_<server>__*"`.

**The command exited `1`. Did a case fail?**
Possibly, but `1` also signals a load error, an untrusted plugin directory, a run that ended on an API error, or some other failure. Exit `0` needs every case at the threshold and nothing else failing the run.

**What do `2`, `130` and `143` mean?**
In order: a partial run, an interrupted run, and a terminated run.